An IT administrator at a small accounting practice has a token in hand and wants the shortest possible test that her script can put a call on the calendar, run straight from a terminal.

The quick start in the Zoom plugin's Meeting Automation guide (the plugin is partner-built and lives in Anthropic's knowledge-work-plugins repository) creates a Zoom meeting with a `POST` to `https://api.zoom.us/v2/users/me/meetings`. The request carries two headers, `Authorization: Bearer {accessToken}` and `Content-Type: application/json`, and a JSON body with `topic`, `type` set to 2, `start_time` as a UTC timestamp and `duration`:

```bash
curl -X POST "https://api.zoom.us/v2/users/me/meetings" \
  -H "Authorization: Bearer {accessToken}" \
  -H "Content-Type: application/json" \
  -d '{
    "topic": "Automated Meeting",
    "type": 2,
    "start_time": "2024-01-15T10:00:00Z",
    "duration": 60
  }'
```

She replaces `{accessToken}` with her own token, which needs to come from a Server-to-Server OAuth or OAuth app with the `meeting:write` scope.